**Can a managed SSH connection in Claude Desktop open straight into our project folder on the server?**

Yes, in Claude Desktop 20.12914.0 or later. Add `startDirectory` to the connection's entry in `sshConfigs`, the key that pre-configures SSH connections, and new sessions start in that folder on the host. The value must begin with `/` or `~/`:

```json
{
  "sshConfigs": [
    {
      "id": "build01",
      "name": "Build server",
      "sshHost": "build01.dev.example.com",
      "startDirectory": "~/projects"
    }
  ]
}
```

Setting a default folder doesn't skip the trust step. Users still confirm that they trust the folder.